Yusuf is coding the sidebar of a Model Context Protocol (MCP) client and needs a label for every server and every tool. Some arrive with a friendly label and some do not, and his current workaround prints "Untitled" for the rest.

MCP 2026-07-28 gives a fallback order. The optional `title` field is the human-readable label intended for UI and end-user contexts. If `title` is not provided, `name`, the programmatic identifier, should be used for display. For an `Implementation`, the object describing an MCP implementation, `name` is required, so "Untitled" is never needed there.

A `Tool` is the exception. When a tool has no `title`, its `annotations.title` should be given precedence over `name` if present. Yusuf's tool rows therefore try `title` first, then `annotations.title`, and finally `name`, while his server rows go from `title` straight to `name`.